**We've spent weeks comparing agentic coding tools, and my view is that once we pick the best one, the rollout basically takes care of itself. Would Anthropic agree?**

No. Anthropic's guide on scaling agentic coding across an organization argues that success "isn't just about choosing the right tool." The guide, which is about adopting Claude Code from pilot to production, says success depends on thoughtfully orchestrating changes in four areas: workflows, team dynamics, skill development, and even how engineering success is measured. Anthropic bases this on its work with engineering teams across various industries and company sizes, through which it says it identified the critical factors separating thriving agentic engineering cultures from those that struggle. On that view, tool selection is one part of the job, and the organizational changes still need deliberate planning.